Getting a developer's machine ready for a self-hosted Claude Managed Agents server takes a login, an exported URL and a dedicated terminal. The terminal is dedicated because Claude Code and `docker compose` read the same variable that directs the `ant` CLI, and they must be run elsewhere. The URL has to match in both places, and the export has to be entered again in each terminal opened later. At the top of the extracted archive, the developer logs in with `./cma-server-admin login https://cma.example.com`, then sets the variable with `export ANTHROPIC_BASE_URL=https://cma.example.com`.